**Client settings worksheet: streaming schema-bound extraction on Claude Opus 5.6**

A research group streams structured outputs (JSON that follows a schema) from Claude Opus 5.6 to summarize journal abstracts, and it also declares one strict tool. This worksheet fixes four values before the first large run.

**1. Token ceiling.** The group expects about 1,500 tokens of thinking and 1,000 tokens of JSON, so 2,500 in total. With structured outputs or strict tool use, Claude Opus 5.6 can consume more output tokens than appear in the response. Allowing about double gives `max_tokens=5000`. The field is `maxTokens` in Java and PHP, and `MaxTokens` in C# and Go.

**2. Idle timeout.** The HTTP proxy drops connections after 10 quiet seconds. These streams deliver output in larger pieces, and as much as 30 seconds can pass between events. The group raises the timeout above 30 seconds.

**3. Retryable errors.** The API can return 429 or 529 while it compiles a JSON output schema, so both codes go on the retry list.

**4. Incomplete tool calls.** A streamed call counts as finished only once its `content_block_stop` event arrives. Without that event, the client drops the call: it doesn't execute it and doesn't include it in the next request. The client also expects that such a stream may close with an `error` event.

Retries have a limit that no client setting removes. Some abstracts never state a sample size. If the schema requires one, Claude Opus 5.6 can fabricate a number or fail to match the schema, and another attempt might not help. The group therefore allows `null` for that field, using `anyOf` in place of `nullable`:

```json
{"anyOf": [{"type": "integer"}, {"type": "null"}]}
```

Making the field optional would also work, but the prompt asks for `null`, so the schema must accept it.